Error handling problems that stay hidden, and logging that falls short, are the targets of one agent in the PR Review Toolkit plugin from claude.com. A user can ask "Review the error handling in this module" to start silent failure detection, and the agent that responds to that kind of request is called Silent Failure Hunter.